**Q: Rule of thumb wanted: when is sending a tool result later worth it on the Claude Messages API, and when is it overkill?**

Look at the tool's run time. Async tools, where you answer a call at once with `status: "running"` and deliver the real result later, are meant for custom tools that take minutes. A build, a test run, and a job on another system are the typical cases. If the tool comes back in seconds, return an ordinary `tool_result` instead. That is simpler, because a result sent later usually costs another request and a response. An order lookup that finishes in a second belongs on the ordinary path, and a four-minute test suite is a good candidate for async.